**Five questions a manager asks before approving self-hosted Claude Managed Agents**

**1. How do we get it?** Ask your Anthropic account team for access. Access belongs to a Claude Console organization, so colleagues in an organization that already has it sign in to the Claude Console and switch to that organization.

**2. What do we operate ourselves?** Three things: the server, its database, and the sandboxes. Programs called workers pick up work from the server and run the agent's shell and file tools inside those sandboxes. An agent's command has the same network access as the worker that runs it, so the access you grant the worker's container or VM is the access the agent's commands get.

**3. Do conversations stay inside our network?** No. The inference provider, meaning the service that answers the server's model calls, gets the conversation so far on every call: prompts, tool inputs, and tool results. The default provider is the Claude API, and only with that provider does the server connect directly to Anthropic. You can configure a different one.

**4. Can agents search the web from day one?** The web search and web fetch tools stay off until you turn them on in the server's settings. Where the provider offers them, the provider runs them, and the server opens no connection of its own for either tool.

**5. How does Anthropic know that a call is ours?** On Claude API calls, the server's credential identifies your organization. Two other values in the traffic don't identify your deployment by themselves: the `User-Agent` header, which names the server software and version, and the `cma-server` label sent as `metadata.user_id`.